An operations associate at an advisory firm is helping with a review for a client, and the custodian's data shows no purchase cost for one position. He wants to know whether the review will estimate a plausible number so that the tax section looks complete.

The portfolio-rebalance-review skill in Anthropic's Claude for Financial Advisors plugin rules that out. It tells Claude never to fabricate holdings, tax lots or cost basis. A tax lot is a batch of a security acquired at one time, and cost basis is the figure that a gain or loss is measured against. The skill pulls holdings and tax lots from the custodian (Schwab) and performance from the connected portfolio platform.

Its instruction for a gap is direct: "When a connected source doesn't confirm a figure, say so — never fill the gap with an invented number." The associate should expect the missing figure to be reported as unconfirmed.